A pharmaceutical-packaging manufacturer on Claude Enterprise has a capacity alert with a token threshold tuned to figures from `/v1/organizations/usage_report/messages`. That legacy endpoint isn't available to Claude Enterprise organizations, so the integration, which used an Analytics API key, is moving to `GET /v1/organizations/analytics/usage`.

The threshold should be recalibrated before the alert goes live. The legacy report leaves out usage from some Claude products, among them Cowork, text chats in Claude, and Claude Code in the terminal. The Usage and Cost Analytics API (beta) counts that usage, so its totals can be higher for the same dates even when nobody's habits have changed.

A baseline taken from the new endpoint over past weeks gives a comparable threshold. Charts that join old figures to new ones should mark the switch date, because the two series don't cover the same products.